**Q: A colleague told me the MCP Enterprise Interest Group was chartered back in 2025. I'm writing an internal summary and want the date right. When was it?**

Your colleague has the wrong year. The initial charter of the Model Context Protocol (MCP) Enterprise Interest Group was filed on 2026-04-13, that is, April 13, 2026. That filing is the entry in the charter's changelog, recorded as "Initial charter filed". For context in your summary, the charter sets the group up as an Interest Group that identifies and documents the requirements gaps enterprises meet when deploying MCP in production.